Outreach that runs over several emails, with wording personalized for prospects, is known as a multi-step email sequence. Claude users can have such a sequence drafted and then created in Apollo, where it is available for the user to review. Drafting and creation for review are both functions of the Apollo.io connector found in the Claude marketplace.